**How is the endpoint reference in the Voila API plugin for Claude organized? I want to know whether labels and auth are in there before I install it.**

Both are included. The Voila API plugin, listed in the Claude plugin marketplace, contains documentation for Voila's endpoints (the individual addresses an API exposes for each operation) across nine categories:

1. Authentication
2. Couriers
3. Labeling
4. Tracking
5. Smart shipping
6. Pricing and services
7. Webhooks
8. Utilities
9. Third-party integrations

Authentication and labeling each have their own category. Pricing and services count together as a single one, which is how the list comes to nine. The listing describes this endpoint documentation as "detailed".